**`BucketName` and `OrganizationId` in the EFS stack. Rules for each?**

`BucketName` is the name of the S3 bucket that the Enterprise Frontier Safeguards (EFS) CloudFormation stack creates in your account. It accepts lower-case letters, digits and hyphens; dots are rejected. Use the name you entered in the Claude Console or, if another company registers the bucket for you, the name you gave that company.

`OrganizationId` is the Anthropic organization id, exactly as you were given it. A lower-case hyphenated UUID is one valid form. Your AWS Organizations id does not belong here. The stack's roles require an external id made from this value on every assume-role call, so any other value leaves Anthropic unable to use them.